`CLAUDE_CODE_DISABLE_1M_CONTEXT=1` keeps Claude Code's assumed context window at 200K for a model ID that it doesn't recognize. Version 2.1.323 of Claude Code, Anthropic's agentic coding tool, raised that assumption from 200K to 1M. Users who only want compaction to happen sooner can use `/autocompact`. The changelog attaches a warning: a session on another vendor's model with a smaller window can fail every turn once it is full, until `/clear` is run, so the variable should be set before the session fills.

```
CLAUDE_CODE_DISABLE_1M_CONTEXT=1
```